Planning sessions in an event-catering agent run for hours, so the developer wrote a helper that replaces old turns with a home-made summary. Each replacement edits the history, which breaks preserved thinking: the check that a replayed `thinking` block still follows an unchanged conversation.

On-demand compaction, beta `compact-2026-09-04`, gives compaction an append-only form in which thinking in the kept turns stays valid. A compaction request carries exactly the `messages` of a request already sent, plus this field:

```json
"compaction": {"type": "summarize"}
```

The beta header goes on that request and on every request that carries the returned `compaction` block.

The form is offered on the Claude API, Claude Platform on AWS, Google Cloud Vertex AI, Microsoft Foundry and Claude in Amazon Bedrock (`bedrock-mantle`). Supported models differ by platform, so treat it as unavailable for a model not listed on yours.